**SharedArrayBuffer and HD in the Zoom Video SDK for Web**

SharedArrayBuffer is required for HD video in the Zoom Video SDK for Web. Its availability can be tested with `typeof SharedArrayBuffer === 'function'`. When the test fails, COOP/COEP headers need to be enabled, and the example in the Zoom plugin for Claude logs a warning that says so:

```javascript
const sabAvailable = typeof SharedArrayBuffer === 'function';
if (!sabAvailable) {
  console.warn('HD requires SharedArrayBuffer - enable COOP/COEP headers');
}
```